A variant that costs more or responds more slowly can look like the winner at first glance if the chart or colour scale treats larger numbers as good. When checking the full eval report that the claude-api skill builds with `build-report.mjs`, confirm that cost, latency and error rate read in the correct direction. These are lower-is-better metrics, and a display implying the opposite gives a backwards first impression.